**`spawn-runner` and the auto mode update**

The `spawn-runner` hook starts on-demand Claude Code self-hosted runners, so the auto mode update, which prepares for checks moving to the server before February 16, 2027, is made in the image and environment variables that hook uses. Don't restart on-demand runners. Wherever the update steps call for a restart, start a new session on a newly started runner instead. Self-hosted environments are in public beta on Team and Enterprise plans.